**Custom connectors: precautions before connecting**

A custom connector links Claude to a remote Model Context Protocol (MCP) server by URL, and the service is unverified. Its tools can read, create, modify, or delete data, so the precautions before connecting include these:

* Connect only to servers from trusted organizations.
* During authentication, carefully review the permission scopes that are requested.
* Monitor for unexpected changes in how the tools behave.